A media company's data team is loading its history of Claude events into a search index. After a crash the job left a hole, because it had saved its place before writing the rows.

The Activity Feed of the Compliance API fits a backfill loop, which pages through older activities using `has_more` and `last_id`. It starts from a stored cursor (a position marker), or omits `after_id` to start from the beginning. It sends `after_id=<last_id>` until `has_more` is `false`. In pseudocode:

```text
cursor = stored_cursor
loop:
  if cursor is not null:
    page = GET /v1/compliance/activities?after_id={cursor}&limit=100
  else:
    page = GET /v1/compliance/activities?limit=100
  store(page.data)
  if page.last_id is not null:
    cursor = page.last_id
  if not page.has_more: break
persist(cursor)
```

The final `last_id` is persisted only after every page it covers has been stored, so the saved position never runs ahead of the index.